A financial-modeling assistant answers on Claude Mythos 5.2 and, when a request fails, retries the same conversation on an older Claude model. The developer forwards the full transcript and assumes the earlier reasoning carries over.

It doesn't. Thinking blocks produced by Claude Mythos 5.2 or Claude Fable 5.2 cannot be read by any model released earlier. When such blocks are replayed to an earlier model, the Claude API drops them on that request.

Prompt caching offers no workaround here. A dropped thinking block changes the messages cache from its position onward, and the fallback is also a model switch, which rebuilds the tools, system and messages caches because caches are scoped to one model. To keep both the reasoning and the cache, the assistant should continue the conversation on Claude Mythos 5.2 and pass its thinking blocks back unchanged.